**What could an adaptive security automation system actually do when it spots suspicious traffic or behavior?**

Anthropic's Zero Trust for AI agents guide lists the actions that Agentic SOAR, its name for the adaptive next generation of Security Orchestration, Automation, and Response platforms, could take. They include automated quarantine or isolation at the network or system level, dynamic access control adjustments at the user or resource level, terminating sessions, and revoking credentials. All of them are meant to run through the identity-based isolation and short-lived-credential infrastructure that the guide covers in its Part III.